A team that wants one agent to use uploaded skills alongside skills kept in its codebase doesn't have to pick a single route in the Claude Managed Agents beta. The agent's skill list includes entries from each within the same session. One route is the Skills API, through the agent's `skills` field, and the other is repository skills, discovered from `.claude/skills/` in a GitHub repository mounted on an Anthropic-hosted (`anthropic_cloud`) environment.